**The `batch_tool` specification**

`batch_tool` is the tool specification given in the Claude Academy course "Claude with Amazon Bedrock" for letting Claude invoke multiple other tool calls simultaneously. Its input schema is an object with one required property, `invocations`, an array in which every item names a tool and supplies that tool's arguments as a JSON string.

```json
{
  "name": "batch_tool",
  "description": "Invoke multiple other tool calls simultaneously",
  "input_schema": {
    "type": "object",
    "properties": {
      "invocations": {
        "type": "array",
        "description": "The tool calls to invoke",
        "items": {
          "type": "object",
          "properties": {
            "name": {
              "type": "string",
              "description": "The name of the tool to invoke"
            },
            "arguments": {
              "type": "string",
              "description": "The arguments to the tool, encoded as a JSON string"
            }
          },
          "required": ["name", "arguments"]
        }
      }
    },
    "required": ["invocations"]
  }
}
```